A senior analyst reviewing a study of gym members wants two views of the data. She first wants to see how everyone answered every question, and then to follow one surprising comment about class schedules further. Quillit, a qualitative research product developed by Civicom, uses Claude for both. Its research overview gives a bird's-eye view of all research questions and responses across all interviews. Its conversation threading allows researchers to explore specific insights. Anthropic's case study on Quillit lists these two functions alongside transcript summaries, data querying and contextual citations as the key parts of the research process where Quillit uses Claude.